An internal request form at a drone-mapping company has one field labeled "key identifier," and teams fill it with whatever they find first. The developer who maintains the form is adapting it for a flight-log summarizer on Claude Platform on AWS, which will use a customer-managed encryption key (CMEK) from AWS KMS.

The field needs two rules. When a key is added in the Claude Console, Anthropic rejects alias ARNs, and it rejects multi-Region keys. So the form should ask for the ARN of the key itself and require that the key was created as a single-Region key.

An alias is still fine as a label: a key can be called `anthropic-cmek` in the KMS console. The value to submit comes from opening the key under **Customer managed keys** and copying its ARN, or from `KeyMetadata.Arn` in the output of `aws kms create-key`.